**How an incoming hostname finds its upstream in an MCP tunnel**

When a request reaches the proxy of a Claude Platform MCP tunnel (research preview), the whole hostname is compared with the configured keys first, so an exact full-hostname entry takes priority. Failing that, the tunnel's base domain (`tunnel_domain`) is removed from the end, and what is left, for instance `wiki`, is looked up as a subdomain. The table consulted in both steps is `routes`, which pairs string keys directly with upstream URL strings as a `map[string]string` and is not written as a list of entries.